**Bypass permissions mode under the HIPAA configuration**

Bypass permissions mode lets Claude act with fewer approvals from the member in the Claude Code terminal and the Code tab of Claude Desktop. In a Claude Enterprise organization with the HIPAA configuration applied, the setting that brings local Claude Code and Cowork under Anthropic's Business Associate Agreement (BAA), the mode is covered and is available unless managed settings turn it off. Covered means only that the BAA applies; whether to allow the mode is the organization's decision.